Two kinds of change cost a Claude request its cached conversation history and spare the cached tool definitions and system prompt. One is adding an image to the prompt or taking one out, wherever it sits. The other is a parameter change: sending a different `tool_choice` than the earlier request did. Prompt caching invalidates only the messages cache in both situations.